**Pause Deployment with curl on the Claude API**

Pause Deployment, in the Managed Agents beta, is called on `api.anthropic.com` as a POST that carries no request body. The deployment to pause (a configured agent instance) is named in the URL, and the API key is sent as a bearer token:

```bash
curl https://api.anthropic.com/v1/deployments/$DEPLOYMENT_ID/pause \
    -X POST \
    -H 'Content-Length: 0' \
    -H 'anthropic-version: 2026-10-21' \
    -H 'anthropic-beta: managed-agents-2026-04-01' \
    -H "Authorization: Bearer $ANTHROPIC_API_KEY"
```